Some fields in Claude's structured outputs (responses that follow a JSON schema) should take one of a few known values, not free text. The Anthropic Ruby SDK has a dedicated type for constraining a field this way in an `Anthropic::BaseModel` class. That type is `Anthropic::EnumOf`, written with the allowed values in brackets, as in `Anthropic::EnumOf[:a, :b]`.

```ruby
class Output < Anthropic::BaseModel
  required :choice, Anthropic::EnumOf[:a, :b]
end
```